Raj starts many short Claude Code sessions a day in bypassPermissions mode on a throwaway test machine, and he is tired of confirming the same dialog before the mode begins. He tried to silence it from the repository's shared settings file.

The right Claude Code setting is `skipDangerousModePermissionPrompt`, which skips the confirmation dialog shown before bypassPermissions mode. The trouble is the location. This key's scope is user, local or managed settings, and the project file `.claude/settings.json` is not among them.

Raj has three valid places for it: his user settings in `~/.claude/settings.json`, the local file `.claude/settings.local.json`, or the managed settings that his organization deploys. Moving the key out of the project file and into his user or local file puts it in a scope where it is allowed.